**`startup()` and `prewarm()` in the TypeScript Agent SDK**

`startup()` is a call in the TypeScript version of the Claude Agent SDK that pre-warms `claude` CLI subprocesses ahead of incoming traffic. It serves the long-running session pattern, where persistent containers handle ongoing work. `prewarm()` is the alternative for one specific case: use it instead of `startup()` if a session's working directory isn't known until that session's first request arrives.